"I lost my connection mid-research, but the work continues on the server" is a message from the Chat SDK × Claude Managed Agents quickstart meaning that the Anthropic event stream dropped mid-turn. The user should not resend, since that would queue a duplicate research run, and should instead reopen the chat from the sidebar once the turn finishes. `Research run stopped early (retries_exhausted)` calls for the opposite response. It means the model or sandbox hit repeated errors, commonly model overload, and `session.error` lines in the server log say which. That failure is transient, so the message should be sent again.